The engineer behind a laundry-pickup chatbot wants to tell Claude, partway through a chat, that same-day slots have sold out. Expecting an opt-in of some kind, he goes looking for a special header to switch the ability on.

None is needed. Mid-conversation system messages, the Claude API's `{"role": "system", ...}` entries in `messages`, are gated by model and not by a beta header. In the Anthropic Python SDK they go through the regular `client.messages.create`:

```python
import anthropic

client = anthropic.Anthropic()
response = client.messages.create(
    model=MODEL_ID,  # must support mid-conversation system messages
    max_tokens=16000,
    messages=[
        {"role": "user", "content": "Can you collect my shirts today?"},
        {"role": "system", "content": "Same-day slots are sold out."},
    ],
)
```

The thing to verify is `MODEL_ID`. If it names a model without support, the API returns a 400 reading `role 'system' is not supported on this model`.